**When did Claude 2 show up on Amazon Bedrock, and was anyone named as using it?**

Anthropic announced on August 23, 2023 that Claude 2 was available to customers on Amazon Bedrock, the fully managed service that makes foundation models accessible through an API. The announcement, titled "Claude 2 on Amazon Bedrock," named three example teams building with the model there: LexisNexis Legal & Professional, a provider of information and analytics; Lonely Planet, known for travel information; and Ricoh USA, which offers workplace solutions and digital transformation services. An executive from each of the three companies was quoted on the choice.